Anthropic Skills and custom Skills differ in who maintains them and who can use them. The first group of Agent Skills is pre-built, kept up by Anthropic, and available to all users of the Claude API. The second group is the developer's responsibility: a custom Skill is uploaded and managed through the Skills API, and it remains private to the developer's workspace. Both kinds are folders of instructions, scripts, and resources for Claude.